**System message placement rules in the Claude API**

The system message placement rules govern where a `role: "system"` message, an operator instruction added partway through a Claude API conversation, may appear on a model that accepts such messages. The message is added after the newest user message. That holds even when the user message contains tool results. If the conversation currently ends with Claude's turn, the instruction has to wait until the next user message is in place. The API answers a request that breaks these rules with a 400 error.